How does an app get Claude Opus 5.6 to use one particular tool when forcing isn't supported? It tells the model in the prompt when the tool applies, for example "Use the get_weather tool.", and it adds strict tool use or structured outputs. It also includes a code path for replies that lack a `tool_use` block, since the model might answer without calling anything. The request setting that goes with this approach is the `auto` type of `tool_choice`.